macOS TCC automation consent stands in the way of a sandboxed command that tries to script an already-running application through Apple Events, but it offers no such barrier when the command launches an application with `open`. This difference applies in Anthropic Sandbox Runtime (srt) once the `allowAppleEvents` option, which re-enables Apple Events and Launch Services open requests, has been enabled.